**Field guide: three kinds of bad tool input in a streaming Claude agent (TypeScript)**

With `stream: true` and `eager_input_streaming: true` on a tool, the beta tool runner of the Claude TypeScript SDK receives tool input as it is generated, and a tolerant parser turns it into an object when the block closes. Consider a `get_weather` tool whose schema requires a string named `location`.

**Specimen 1: parses, but has the wrong shape.** The `location` field is missing or is a number. If the tool was built with `betaZodTool`, the runner compares the input with the Zod schema and does not call `run`. If it was built with `betaTool()` and JSON Schema, nothing validates it at runtime, so the check belongs inside `run`.

**Specimen 2: does not parse at all.** The `for await` loop rejects. An `is_error` tool result cannot be sent, because the `tool_use` block never completed and left no `tool_use_id` to answer. The remedy is to wrap the loop, rethrow API errors, and re-issue the turn on a new runner, with a limit on consecutive failures:

```typescript
catch (err) {
  if (err instanceof Anthropic.APIError || attempt >= 2) throw err;
  runner = client.beta.messages.toolRunner({ ...runner.params });
}
```

Here `attempt` counts failures in a row and returns to 0 after a completed turn, and `runner.params` holds the conversation so far.

**Specimen 3: cut short, but valid.** A shortened `location` is still a string, so the schema may accept it. Releases of `@anthropic-ai/sdk` before 0.121.0 run that turn's tools regardless, so `stop_reason` has to be checked on each turn. Truncated answers containing only text need no guard and are just returned.